Code that loops over keys and reports success when no signature failed would accept a checkpoint after checking zero signatures. A verifier of Anthropic's Access Transparency transparency log (beta, Compliance API) has to refuse a freshly fetched checkpoint in that case, which arises for instance when it implements none of the signing algorithms. Refusal is equally mandatory if a key that must sign lacks a signature line or yields an invalid signature. The zero-signature case is the "no key is required" rejection rule.